**Forum reply: "I listed the host on my vault credential, so why can't my Managed Agents session reach it?"**

> My Go service creates an `environment_variable` credential for Notion in a Claude Managed Agents vault (beta). I put `api.notion.com` in the credential's allowed hosts, but requests don't succeed.

You have configured one of two required levels. A vault stores an end user's credentials, and the host list on a credential only determines which outbound requests have the real secret substituted into them. It does not open a route to the domain. Reachability is set at the environment level, so `api.notion.com` must be permitted there too. Each level can include the domain by listing it in `allowed_hosts` or by using `unrestricted` networking, and both must include it.

For reference, the credential side looks like this in Python:

```python
env_credential = client.beta.vaults.credentials.create(
    vault_id=vault.id,
    display_name="Notion API key for sandbox",
    auth={
        "type": "environment_variable",
        "secret_name": "NOTION_API_KEY",
        "secret_value": "ntn_your-secret-here",
        "networking": {
            "type": "limited",
            "allowed_hosts": ["api.notion.com"],
        },
    },
)
```

Switching the credential to `"type": "unrestricted"` would not fix the environment level. That setting is for callers that reach domains you can't list in advance. You know your host, so stay with `limited`, which is strongly recommended for security because the key is then never shared with unauthorized hosts.

Since you work in Go, translate the names as well. Go and C# use `DisplayName`, `SecretName` and `AllowedHosts`, while Java and PHP use `displayName`, `secretName` and `allowedHosts`. If you add MCP credentials later, `mcp_server_url` becomes `MCPServerURL` in Go, `McpServerUrl` in C#, `mcpServerUrl` in Java and `mcpServerURL` in PHP.